**Q: We're planning to put an extra room on the back of the house, and I'd love to see it in 3D. Am I right that the SketchUp connector for Claude is only meant for small objects like chairs and tables?**

A: No, it is broader than furniture. The Trimble SketchUp listing in the Claude marketplace gives three examples of what you might describe: a room addition, a piece of furniture and a site concept. Your extra room matches the first of those directly. The workflow is the same in each case. You describe what you want to build, and Claude generates models that you can then open, refine and share. Refining can happen by iterating with Claude or by opening the model in SketchUp and modifying it manually.